"Approval fatigue" is the term Anthropic used for users who, after clicking "approve" again and again, might stop paying close attention to what they allow. Repeated prompts also slow development. Wanting Claude Code to be both safer and more effective, Anthropic looked for a better method than a permission request for every action. In October 2025 it announced a shift toward setting boundaries in advance and letting Claude work more freely inside them, the approach known as sandboxing.